Monthly sales figures and traffic numbers are examples of industry data releases that belong on an equity research event calendar. Regulatory comment periods or rulings go there as well, along with trade shows and expos. For major conferences, both the dates and the presenting companies are recorded. Together these four items make up the "Industry Events" group in the `catalyst-calendar` skill that Anthropic includes in its GitHub repository anthropics/financial-services.